Network egress, meaning outbound network access, is normally unrestricted for a local Model Context Protocol (MCP) server process. That open exit turns any overcollection or compromise into data loss, because exfiltration needs a way out. The first control is knowing where a server should be talking. An MCP server that wraps one API has a short, predictable set of destinations, and traffic to anywhere else is a signal worth investigating.